**Q: A friend told me there's nothing to adjust in Claude when it comes to model improvement, and that you just get whatever you signed up with. Is that right? I have Max.**

Your friend is mistaken. People on the Claude Free, Pro and Max plans have model improvement privacy settings, and those settings can be changed. As a Max subscriber you are covered. The instructions are in the Anthropic Privacy Center at privacy.claude.com: look in the Consumers collection for the article titled "How do I change my model improvement privacy settings?". If you want background before touching anything, the same collection also has "Is my data used for model training?".